**Q: Which exact model strings got retired June 15, 2026? Need to search our repo.**

Two model IDs were named in Anthropic's June 15, 2026 announcement that Claude Sonnet 4 and Claude Opus 4 were retired from the Claude API:

```
claude-sonnet-4-20250514
claude-opus-4-20250514
```

The first, `claude-sonnet-4-20250514`, is Claude Sonnet 4. The second, `claude-opus-4-20250514`, is Claude Opus 4. Both end in the same suffix, `20250514`, so a search for that number should turn up either string. Every request to these two IDs on the Claude API returns an error, and each place where your code passes one of them to the API needs a different model ID.